How little does a request need before it returns daily Claude API costs? An intern on a game studio's tools team asks this while trimming an old spending script crowded with options. The script calls the legacy Get Cost Report endpoint, `GET /v1/organizations/cost_report`, where `starting_at` is the only query parameter not marked optional. It takes an RFC 3339 timestamp, and time buckets that start on or after it are returned.

```bash
curl -G https://api.anthropic.com/v1/organizations/cost_report \
    -H 'anthropic-version: 2026-10-21' \
    -H "Authorization: Bearer $ANTHROPIC_API_KEY" \
    -d 'starting_at=2024-10-30T23:58:27.427722Z'
```

Curl's `-G` flag turns the `-d 'starting_at=...'` value into a query parameter on a GET request. The parameters `bucket_width`, `ending_at`, `group_by[]`, `limit` and `page` are all optional. New integrations should use `GET /v1/organizations/analytics/cost` in the Usage and Cost Analytics API.